**Q: After reloading VS Code, Claude Code showed a notice saying my conversation `was not reopened`, and I got a new chat. Is the old conversation damaged?**

No, the conversation is unchanged. In the Claude Code VS Code extension, a notice containing `was not reopened` after a reload means that the conversation failed to finish opening twice in a row. Because of those two consecutive failures, a new chat opened in its place.

To make another attempt at loading the original conversation, click **Open it anyway**. If the chat panel then freezes or shows `Something went wrong` while the conversation loads, run **Developer: Reload Window** from the Command Palette.